**I stored the invite ID. Quickest way to check that single invite?**

Fetch it directly with `GET /v1/organizations/invites/{invite_id}`. This Admin API endpoint returns one invite from your Claude Enterprise organization, so you don't have to scan the full list. The matching Python SDK method is `client.organization.invites.retrieve`, which takes the ID as its argument:

```python
client = anthropic.Anthropic()

invite = client.organization.invites.retrieve("invite_01QrStUvWxYzAbCdEfGhIj")

print(f"email: {invite.email}")
print(f"status: {invite.status}")
```

The `status` field tells you whether the invite is `pending`, `accepted` or `expired`. Use an Enterprise Admin API key with the `read:members` scope.